**How long to wait before killing a runner**

A process supervisor sends `SIGTERM`, waits for a period called the stop timeout, and then kills the process. For a Claude Code self-hosted runner, which executes cloud sessions on your infrastructure in a self-hosted environment (Team and Enterprise plans, public beta), that period has to be long enough for sessions to shut down cleanly. You don't have to guess the minimum, because every runner reports it in its log when it starts. At default settings the value is 80 seconds, and the line reads `This runner needs up to 80s`.